"Share what you discover" is one of the three behaviors of a Claude Code champion, the engineer who helps a team adopt Claude Code. The champion posts prompts, screenshots and small wins from their own work in places the team already reads, such as an engineering channel, a standup thread or a pull-request description. These posts persuade more than external documentation does, because the examples come from the team's own codebase and colleagues can see exactly how Claude Code applies to problems they share.